# Code review: a hard-coded caching multiplier in a Python cost estimator

This plain Python helper estimates what a Claude API coding agent would cost with prompt caching turned off:

```python
CACHING_FACTOR = 3.3

def uncached_estimate(metered_usd):
    return metered_usd * CACHING_FACTOR
```

**Define the constant.** Anthropic's caching factor is a ratio built from recorded token counts. The numerator charges every input token at the input price and keeps output tokens unchanged. The denominator is the cost as a customer's organization is metered, where a task's first request counts as a cache write.

**The value 3.3 belongs to one configuration.** It describes Claude Opus 5.5 at its default effort level, `medium`, on Anthropic's 478-problem subset of the SWE-bench Pro coding benchmark. Claude Sonnet 5.5 at its default, `high`, comes out at 3.1 with cache reads at $0.10 USD per million tokens.

**Key on effort.** Effort is a per-request setting that trades cost for intelligence, and the factor climbed with it on both models.

**Key on the cache-read price.** That price differs by model, and it can change. Sonnet 5.5 at `high` gives 2.8 at its launch price of $0.20 USD per million tokens, because dearer reads enlarge the denominator.

Suggested replacement, with display names as keys:

```python
# SWE-bench Pro subset, 478 problems
FACTORS = {
    ("Claude Opus 5.5", "low"): 2.4,
    ("Claude Opus 5.5", "medium"): 3.3,
    ("Claude Opus 5.5", "high"): 3.8,
    ("Claude Opus 5.5", "xhigh"): 5.4,     # one run
    # cache reads at $0.10 USD per million tokens
    ("Claude Sonnet 5.5", "medium"): 2.4,
    ("Claude Sonnet 5.5", "high"): 3.1,    # 2.8 at $0.20 USD
}

def uncached_estimate(metered_usd, model, effort):
    return metered_usd * FACTORS[(model, effort)]
```

These entries describe benchmark runs. An estimate for your own agent needs the same ratio computed from its own token records.